A developer building a tenant-FAQ bot for a coworking space needs colleagues to look over test inputs before any run exists. His draft is an HTML file on the desktop with a stylesheet in a second folder, and he plans to call it `report.html`.

Claude's eval and hillclimb workflow has defaults for pages written by hand. The page is one static, self-contained `.html` file, so the styles move inside it. It lives in the flow directory, the run's folder laid out as `.claude/hillclimb/<flow>/`, with the script that builds it beside it. When the inputs review comes first and that directory does not exist yet, he creates it.

The name has to change as well. `report.html` is the report builder's deliverable, and a hand-written page never uses that name. He picks his own:

```text
.claude/hillclimb/<flow>/inputs-review.html
.claude/hillclimb/<flow>/build-inputs-review.mjs
```